**Q: How much testing does a new skill need before review in the single-agent-loop-kit's contributing template? I've tried mine by hand and it seems fine.**

The `CONTRIBUTING-skills.md` template in anthropics/single-agent-loop-kit asks for measured results, through three checklist items. First, the skill ships with its own eval, either in the same folder or linked from it. Second, it was tested with and without the skill, and the score is better with it. Third, the shared end-to-end eval, which the central agent team owns, was run and did not get worse. The two bars differ: the with-and-without comparison must show an improvement, while the shared eval only has to avoid a decline. All three must be true, along with the checklist's other items.